The `/model` picker in Claude Code had a label trimmed in version 2.1.283 (September 25, 2026). Where Opus already has a 1M context window, the text "(1M context)" was dropped from the picker's Opus row and from the Default model's name. Only the label changed, and the context window stayed the same size.